Sending "Apply from a vendor's link" is how a platform starts a customer on applying to Anthropic for Enterprise Frontier Safeguards (EFS) on Claude Platform. When the customer is ready, the platform creates an enrollment link for the user profile for the customer's internal use, unless the customer reports having linked it already. A platform with a non-promptable offering does one thing earlier: before any links are sent, it checks which customers it can serve with EFS.